**If I `export` a variable or install a package in my bash session, will the code execution tool pick it up?**

It won't. With both tools in a request, Claude has two separate execution environments. The bash tool uses the local bash session that your application owns, while the code execution tool uses Anthropic's sandboxed container. No state passes between them in either direction, so variables, packages and files set up in one are absent from the other.

When your application offers both tools, prompt Claude to distinguish the environments. Spell out which one holds your project files and which tasks belong in each, for example: "Run project builds and tests with the bash tool; it shares nothing with the code execution container."